Message Batches is the Claude API's asynchronous route for Messages requests, which are the requests that send messages to Claude. It is built to process those requests in large volumes. Sending them through the Message Batches API brings a 50 percent cost reduction. The endpoint is:

```
POST /v1/messages/batches
```